**ID-JAG validation by the MCP Authorization Server**

ID-JAG validation is a duty of the MCP Authorization Server in the Enterprise-Managed Authorization extension of the Model Context Protocol (MCP). An ID-JAG (Identity Assertion JWT Authorization Grant) is issued by the enterprise identity provider (IdP) and presented by the MCP client in exchange for an access token. Validation typically means verifying the JWT signature against the IdP's JWKS endpoint and checking three properties of the token: its audience, its issuer and its expiration.